A platform team that wants visibility into Claude Code across an organization has two options to set up. OpenTelemetry is the basis of Claude Code monitoring, and the second option is the analytics dashboard. Both arrive fairly late in the rough rollout sequence from Claude Academy's AI-native SDLC playbook, with only the Compliance API and the security model listed after them.